Yesterday's Claude spend goes out to a scheduling-software team in a digest sent shortly after midnight UTC. The timing was chosen when the digest reported token counts from the legacy Usage and Cost API, whose usage data typically appears within about 30 minutes (its cost data is daily). Since the move to the Usage and Cost Analytics API (beta), late-evening figures often look thin.

The newer API runs on a slower clock. Its data typically refreshes within 4 hours of the underlying usage, and it can take up to 24 hours. Sending the digest later, or reporting on the day before yesterday, fits that window better.

Waiting still doesn't freeze the numbers. Values can change afterward, and no fixed date exists after which a month's figures are final. The digest's stored history should therefore be refetched and overwritten as needed.